**Decision guide: can your setup use Claude Code with Chrome?**

Claude Code's Chrome integration lets Claude automate a browser through the Claude in Chrome extension. Answer these questions before installing anything.

**Which plan do you have?** A direct Anthropic plan is required: Pro, Max, Ultra, Team, or Enterprise.

**How do you authenticate Claude Code?** Signing in with `/login` is the supported route. An API key doesn't qualify, and neither does a long-lived token produced by `claude setup-token`.

**Do you reach Claude through a third-party provider?** Providers like Amazon Bedrock, Google Cloud's Agent Platform, and Microsoft Foundry aren't supported. If one of them is your only access to Claude, you need a separate claude.ai account.

**Where does Claude Code run?** Windows Subsystem for Linux (WSL) is an unsupported environment for the integration.

**Is your organization an Enterprise organization with HIPAA enabled?** Claude in Chrome starts out off there. An Owner can switch it on in **Organization settings > Claude in Chrome**. Data sent to third-party sites through Claude in Chrome falls outside the Business Associate Agreement (BAA) that the organization has with Anthropic.

| Setup | Outcome |
|---|---|
| Direct plan with `/login` | Meets the account requirements |
| API key or `claude setup-token` token | Not supported |
| Amazon Bedrock, Google Cloud's Agent Platform, Microsoft Foundry | Not supported; exclusive users need a separate claude.ai account |
| WSL | Not supported |
| Enterprise with HIPAA enabled | Off by default; an Owner can turn it on |